A marketing director has three needs this week. She wants a catch-up on the product launch before a meeting, a regular end-of-day summary for her team, and someone to keep after a vendor contract until it is signed off.

Claude Tag in Slack covers all three, and the wording of the prompt decides which result she gets:

- A question about where things stand and what is blocked returns a one-time status digest.
- A message with a schedule, such as "every weekday at 5pm, post a project digest", sets up a scheduled daily digest.
- A message asking Claude to check a review, nudge when it stalls, and post when it is approved starts a follow-up that runs until an approval lands.

She pastes each prompt as a message to `@Claude` in the project channel.